# How to turn off MCP for Claude Code across an organization

Claude Code lets an administrator disable MCP servers by deploying `managed-mcp.json`, the file that takes exclusive control of MCP, with nothing in it.

**1. Deploy an empty server map.** Place this file at the system path for the platform, for example `/etc/claude-code/managed-mcp.json` on Linux and WSL:

```json
{
  "mcpServers": {}
}
```

It blocks every MCP server apart from those that load under exclusive control, such as in-process servers registered by the app that started the session. Servers that people had configured in Claude Code earlier stop loading by their next session.

**2. Leave the additive keys unset.** An empty map doesn't cancel servers you provide through the `managedMcpServers` managed setting, or anything else you allow alongside the managed set, such as claude.ai connectors admitted by `allowAllClaudeAiMcps`. Those keep loading, so don't set those keys.

**3. Cover Claude Desktop.** In local Code tab sessions, servers that users add to Claude Desktop load despite the empty map. To block them, apply these values where Claude Desktop reads your lists:

```json
{
  "allowedMcpServers": [],
  "allowManagedMcpServersOnly": true
}
```

Also make sure `desktopMcpServersListScope` is not set to `"off"`.

**4. Test the policy.** On a managed machine, run:

```bash
claude mcp add --transport http test https://example.com/mcp
```

The expected result is a failure:

```
Cannot add MCP server: enterprise MCP configuration is active and has exclusive control over MCP servers
```

No real server has to exist at that URL. The policy check turns the command away before Claude Code contacts anything.